A member who strips the label from an editable document and then uploads it leaves nothing to match. That is possible because Microsoft Purview sensitivity labels are stored as text within the file. Two practices follow for an AI security server handling the beta file checks of Claude Enterprise Inference hooks. The absence of a label should never be the sole reason to allow, and files carrying the organization's own labels should be run through the check before anyone depends on it. Accidental uploads, not deliberate evasion, are what a sensitivity label rule addresses.